**Artifact update types in the Compliance API**

`artifact_publishing_enabled`, `artifact_external_sharing_enabled` and `artifact_presence_enabled` are update types in a `ClaudeOrganizationSettingsUpdated` activity returned by `GET /v1/compliance/activities`. In that order, they record changes to an organization's Artifact publishing, Artifact external sharing and Artifact presence settings. All three carry `current_value` and `previous_value`, each boolean or null.

```json
{
  "type": "artifact_external_sharing_enabled",
  "current_value": false,
  "previous_value": true
}
```